**A script exits in a freshly cloned folder**

Yuki wrote a shell script that clones a repository and starts a Claude Code job in it with `claude --bg`. On a new repository, the script now exits with `Workspace not trusted` and no job starts.

The `claude --bg` command starts a background session, one that runs without a terminal attached and shows up in agent view (research preview). Claude Code v2.1.281 made that command, and the commands that restart a session, check workspace trust for the session's directory first. From a terminal in that directory, the trust dialog appears if it hasn't been accepted. Where no dialog can appear, such as in a script, the command exits with the error Yuki saw.

To proceed, she opens a terminal in the cloned directory, runs `claude` or `claude agents`, and accepts the dialog, which saves trust for the workspace. Then she runs the script's `claude --bg` step again.